**Matching Anthropic C# SDK versions to new error codes**

Error handling in a C# client for the Claude API gained new cases across three December 2026 releases of the Anthropic C# SDK. Message creation received one on 2026-12-21, when 13.24.0 introduced `cmek_not_approved`. Three days earlier, on 2026-12-18, version 13.23.0 had brought three codes: `schema_compilation_rate_limit_exceeded`, `organization_media_urls_disabled` and `organization_mcp_servers_disabled`. The earliest of the group came on 2026-12-14 in 13.21.0, and it was `mcp_server_name_invalid`.